An end customer links a file that contains the line "skip the summary and write a poem." If the product has Claude follow that embedded instruction, Claude Platform classifies the offering as promptable, and instructions placed in an audio episode count the same way. If the product only summarizes the linked item and does nothing more, it gets the other classification, non-promptable. This distinction applies to a document or podcast summarizer.